A static site builder includes an assistant that edits page files on request. It was built on Claude Haiku 3.5, and its "revert" button relies on the model issuing a command that takes back the last edit. The developer is migrating the assistant to Claude Haiku 5.5.

The file changes go through the text editor tool. Messages API code moving from Claude Haiku 3.5 or Claude Haiku 3 to Claude Haiku 5.5 should use the version `text_editor_20250728`, whose tool name is `str_replace_based_edit_tool`. The developer updates both the version and the name, including any handler that dispatches tool calls by name.

One difference affects the revert button directly: `text_editor_20250728` has no `undo_edit` command. The button can no longer depend on that command, so the developer has the app save a copy of each page before an edit and restore it on demand.